**Decision guide: choosing an Apps endpoint for project tags in the Claude API**

The Apps part of the Claude API's beta organization reference (platform.claude.com/docs/en/api/beta/organization/apps) covers project tag keys, the values listed under each key, and the tags that a project carries. Its endpoints all sit under `/v1/organizations/apps`. The first choice to make is whether the task concerns the organization's keys or one particular project.

**To find out which tag keys the organization has,** use List Project Tag Keys. Its path contains no identifier, and the newest keys come first in the results.

```
GET /v1/organizations/apps/project_tag_keys
```

**To see how one project is tagged,** use Get Project Tags, which retrieves the tags of the project identified by `claude_project_id`.

```
GET /v1/organizations/apps/projects/{claude_project_id}/tags
```

**To set a tag on a project,** use Update Project Tags. Only the keys being changed need to be named, because the endpoint merges the changes into the project's existing tags.

```
POST /v1/organizations/apps/projects/{claude_project_id}/tags
```

**To take a tag off a project,** use Update Project Tags as well, since the same POST handles both setting and removing. Omitting a key from the request is not a way to remove it: values for keys that are not named are kept.

Paths give a quick way to tell the two families apart. Those containing `project_tag_keys` concern keys and their value lists, and those containing `projects/{claude_project_id}/tags` concern the tags on a single project.